Two ways of writing a Go request give the same thinking mode on Claude Sonnet 5.6, Claude Opus 5.6, Claude Opus 5.5 and Claude Opus 5. One leaves the thinking configuration out; the other asks explicitly for adaptive thinking, in which Claude sets its own amount of internal reasoning. The Claude API treats them as equivalent on these four models. In the Anthropic Go SDK, the explicit version fills the `Thinking` field with the adaptive union:

```go
adaptive := anthropic.ThinkingConfigAdaptiveParam{}
params := anthropic.MessageNewParams{
    Model:     "claude-sonnet-5-6",
    MaxTokens: 16000,
    Thinking:  anthropic.ThinkingConfigParamUnion{OfAdaptive: &adaptive}, // same as omitting this line
    Messages: []anthropic.MessageParam{
        anthropic.NewUserMessage(anthropic.NewTextBlock("Is 221 a prime number?")),
    },
}
```